Estimating the work for a sprint, a backend lead assumes that having a second assistant check each plan will mean background jobs, callbacks and extra storage so that nothing is lost on refresh. The road trip planner quickstart in anthropics/claude-quickstarts needs none of that. Its plan review costs one extra agent, with no queue, no webhook and no second session.

The planner spawns the reviewer as a thread, and that thread lives inside the same Claude Managed Agents session. The thread's lifecycle events cross-post to the event stream that the page already holds open, so the browser opens no new connection for them. The agent-to-agent messages, the draft and the critique, are persisted events. A user who reloads the page therefore still sees the exchange, like everything else in the session.